The discover-brand skill of Tribe AI's Brand Voice plugin for Claude Cowork classes Slack as a conversational source. In source triage, which sorts discovered brand material into tiers, Slack ranks in the CONVERSATIONAL tier. The skill's search guidance adds that recent Slack messages may reveal brand changes that have not yet been documented formally.